At a chain of veterinary clinics, a developer runs a lookup over the practice's own care guides and hands the matches to Claude on Amazon Bedrock. The matches are glued into one long string with home-made separators, because the developer remembers the dedicated format for them as experimental on Bedrock.

That memory is out of date. Search result content blocks, the block type for search results on Claude Platform, became available on Amazon Bedrock on November 21, 2025, with no beta header required. A beta header is the request header that switches on a feature still in beta. The developer can send the care guide matches as search result content blocks in Bedrock requests without adding such a header, and can drop the hand-built separators. The November 21 change named Amazon Bedrock specifically.